Two brothers who run a small bakery are each shopping for a car, and they think about it differently. The older one has a budget, a preferred brand and a limit on how far the car has been driven. The younger one only knows that winter roads worry him.

The CarGurus plugin for Claude handles both approaches, since it searches vehicle listings in two ways. One way uses specific criteria such as price, make, model or mileage, which suits the older brother. The other accepts broader needs, and the plugin's listing in the Claude marketplace gives three examples: "cars that are safe in the snow," "great family cars," and "reliable commuter vehicles." The younger brother can use the first of those phrases as his request, without picking a make or model beforehand.